**`delete()` in `PostgresSessionStore`**

`delete()` is implemented in `PostgresSessionStore`, the Postgres reference adapter for the `SessionStore` protocol in the Claude Agent SDK for Python. It cascades to subpath rows, meaning the rows of the session whose `subpath` column is not the empty string used for the main transcript. The method runs only when you invoke `delete_session_via_store()` from the SDK. No automatic cleanup calls it, so the adapter, which is example code and not a packaged production component, leaves rows in place until you act.